Turning thinking off in the Claude API leaves no room for further thinking settings. Once the `type` in the `thinking` object is `"disabled"` or `"between_tools"` (the value Claude Sonnet 5.5 takes in place of `"disabled"`), anything sent beside it from the set `display`, `budget_tokens` and `block_binding` counts as an extra input. The API does not skip over such a field. It rejects the request with status 400, error type `invalid_request_error`, and the message `thinking.{type}.{field}: Extra inputs are not permitted`.